To type in the Client Secret of an Asana OAuth app a second time, a Claude Code user first drops the existing server entry and afterwards repeats the original `claude mcp add` command for Asana's V2 MCP server. The removal step is:

```bash
claude mcp remove asana
```

Together with a careful recheck of the Client ID, this procedure is what the Asana plugin README prescribes for the `invalid_client` error.